# What comes along when a message thread is copied

A message thread (a beta feature of the Claude Messages API, header `message-threads-2026-08-12`) keeps a conversation on the server for a short time, so that later requests carry only the new messages. The helper in Anthropic's SDKs offers two ways to begin a second thread from an existing one, and they carry different things.

The first is `thread.fork()` (C# and Go: `thread.Fork()`; PHP: `$thread->fork()`; Ruby: `thread.fork`). It duplicates the helper locally and makes no API call. On its first turn, the fork sends the full conversation in a create request of its own, and after that the two threads are independent. The second is `thread.params`, which holds the helper's fields and conversation and can be passed to the method that creates a helper.

| | Fork | New thread from params |
| --- | --- | --- |
| Fields | Copied | Included |
| Conversation | Always all of it, never from an earlier response | All of it, and you can edit it first |
| Request options | Copied | Left out, so pass them again (Ruby includes them) |
| `cache_control` breakpoints of earlier turns | Left out on the first turn | Sent as you originally gave them |
| Thinking blocks | Kept | You can leave them out |

Two rows deserve attention. A request with `thread` set allows at most 4 blocks with `cache_control`. Because the params route resends old breakpoints, counting them is your job.

The last row decides how to change `system` or `tools` on a model with preserved thinking. A fork is unsuitable for that change because the thinking blocks stay in it. Build the new thread from the params and leave the thinking blocks out of its messages.